**Q: I'd like only the local sessions that began in a particular week. What date filters does the Claude Compliance API offer, and are the endpoints of the range included?**

`GET /v1/compliance/apps/sessions/local` accepts a `created_at` query object whose four parameters filter on the time of a session's first inference call:

- `gt`: strictly after the time
- `gte`: at or after the time
- `lt`: strictly before the time
- `lte`: at or before the time

You decide whether the edges count: `gte` and `lte` include the exact instant, while `gt` and `lt` exclude it. For a week, pair `gte` at its start with `lt` at the start of the next week. Every value is an RFC 3339 timestamp, and a UTC offset is required, as in `2026-07-06T00:00:00-04:00`.